Starting a fresh Claude Managed Agents session depends on the agent and environment it refers to still being usable. One state rules a resource out: new sessions cannot reference an agent or an environment that has been archived. Restoring the resource is not an option either, since archiving an agent or environment is permanent, in the same way that an archived session has no unarchive.